`vault_ids` is a session creation parameter in Claude Managed Agents (beta) that references a vault containing stored OAuth credentials. It is passed when the agent uses MCP tools that require authentication. Anthropic manages token refresh on the developer's behalf. Other SDKs spell the parameter differently: `vaultIds` in Java, `vaultIDs` in PHP, `VaultIds` in C# and `VaultIDs` in Go.